**Using `params` with a shortened `messages` list**

The params of a Claude SDK message thread helper bundle its fields with the whole conversation. Message threads are a beta feature that stores a conversation server-side for a short time. Trim the `messages` in those params so the later turns are gone, hand the params to the method that creates a helper, and the result is a new thread that resumes from the earlier point. `thread.fork()` offers no such rollback, since a fork copies every turn.

```text
C#, Go:  thread.Params
Java:    thread.params()
PHP:     $thread->params()
Others:  thread.params
```